**Architecture decision record: tool layer and tracing for a data-analysis assistant**

**Status:** accepted

**Context.** The assistant answers analysts' questions by looking things up online, running calculations and calling our internal metrics service. It uses the Messages API on Claude Models on Google Cloud (Anthropic managed), the Anthropic-run Claude API reached through our Google Cloud project. Version one avoids beta features.

**Decisions**

- *Web lookups:* the web search tool and the web fetch tool, both of which support dynamic filtering on this offering, combined with web domain restrictions.
- *Calculations and files:* the code execution tool. The bash tool and text editor tool remain options. None of these web, code or file tools is marked beta.
- *Metrics service:* custom tools with strict tool use. Async tools, forced tool use, parallel tool use, programmatic tool calling, the tool search tool and fine-grained tool streaming are also available without a beta label if we need them.
- *Observability:* OpenTelemetry, which here includes API tracing and SDK tracing, plus SDK middleware.
- *Refusals:* we handle streaming refusals and classifier refusals, both supported without a beta label.

**Deferred because they are beta**

- The tool runner and its compaction helper.
- The MCP connector and client-side MCP helpers.
- Client-side fallback, server-side fallback and fallback credit, which are listed under classifier refusals.
- Enterprise Frontier Safeguards, including Enterprise Frontier Safeguards for customer traffic and the Safety Cases API.

**Available but unused.** Data residency is supported and not marked beta; this assistant has no requirement for it.

**Follow-up.** Confirm in each feature page's **Availability** section that our chosen Claude model supports the features selected above.